Inside a fitness app's Go codebase sits a helper that builds workout-plan prompts and returns them as `[]anthropic.MessageParam`. It has fed the nightly bulk job for months. Now a second job needs a beta feature, and the developer hopes to plug the same helper's output straight into it.

The helper needs a beta counterpart. In the Claude Go SDK, a Message Batches API job that uses a beta feature goes through `client.Beta.Messages.Batches`, where each request's parameters are a `BetaMessageBatchNewParamsRequestParams`. The switch to beta types reaches down to the conversation itself: the `Messages` field of that struct holds `BetaMessageParam` values. `MessageParam` is the type used by the standard `MessageBatchNewParamsRequestParams`.

The existing helper can keep serving the nightly job on `client.Messages.Batches`, while the beta job gets a builder that produces `BetaMessageParam` values.